Inference hooks, for Claude Enterprise organizations, have an out-of-beta date of October 20, 2026. Anthropic's announcement named Claude Enterprise organizations specifically as the group for which the beta ended. Other features from that week were at a different stage: organization webhooks joined the Admin API in beta on the same day, and the Claude Tag API opened in beta for Claude Enterprise organizations on October 23, 2026.